`present_plan` is the tool that the `planning-goals` skill in Anthropic's anthropics/commerce-agents repository tells Claude to use for showing a multi-item shopping plan. Each step gets a short label, one line of detail, and its items, with Claude's pick first where there is a choice. The framing turn, when only the outline is sent, carries no items. When the deployment registers a presentation tool built for the plan's shape, that tool is used in place of `present_plan` under the same rules.